**Q: Clearing disk space. Can I delete `~/.claude-science`? I figure it's all synced to my Claude account anyway.**

Don't delete it yet, because the Claude Science desktop app can't get that folder back from your Claude account. It's the app's data folder (`%USERPROFILE%\.claude-science` on Windows). Deleting it removes all your projects, artifacts, conversation history, environments, and settings, and it signs you out.

The desktop app has closed and Claude Science is now in Claude, and deleting the folder also removes the work you could add to Claude. Add your work first at claude.ai/move-claude-science. Then copy out any other files you want to keep, and only after that delete the folder.